**Turning an ongoing stream of work into a project**

Holding one API under its latency target is the right size for a Claude Code project: a single stream of work that you keep feeding. To set one up with no existing session behind it, reach the Projects page first. Its browser address is claude.ai/code/projects/browse, and in the Code tab of the desktop app the **Projects** item sits in the left sidebar, the **More** menu, or the **Your library** tabs. Choosing **New project** or **New** there opens the **New project** dialog, and **Create project** finishes the job. Projects are in public beta.